"Does this kind of AI help hold up at a company with a very large customer base?" a technology director at a regional utility asks before proposing a pilot. One data point comes from Anthropic's December 17, 2026 article about T-Mobile, which stated that the wireless company serves more than 140 million customers. According to that article, T-Mobile was doing three things together: modernizing its technology, bringing more engineering in-house, and asking Claude to help its teams design, build, test, and improve software. The director should present the example with that context, since Claude was one part of a wider effort. The article credited the combination of Claude, modernized technology and engineering expertise for T-Mobile's launch of T-Mix, its personalized wireless plan offering, in months.